**Keeping a slow `PreToolUse` hook from refusing calls**

To stop a slow or undecided `PreToolUse` hook from getting tool calls refused in Claude Code, you have three moves. Give the hook more time with a higher `timeout`. For `command` and `http` hooks, you can set the following:

```json
"onFailure": "continue"
```

For an agent hook that keeps causing refusals, rewrite the check as a `command` hook. These remedies apply to Code Mode, the experimental feature that runs tool calls from Claude's JavaScript, and the error that they address is `the hook did not finish`.